**Q: I keep `claude remote-control` running under a service manager on my home server. How can the manager tell that it stopped and should be started again?**

Check the exit status. Claude Code 2.1.325 (November 13, 2026) changed `claude remote-control` to report these cases with distinct codes so that a service manager can start it again:

- Status 4: the command stopped by itself.
- Status 69: it couldn't register.
- Status 0: a single-session run stopped by itself. Those runs were left out of the change and still exit 0.

Configure your service manager to start the command again on 4 and 69. Run `claude --version` first to confirm that the server has 2.1.325 or later, since these codes arrived in that release.